When `srt claude` will not launch Claude Code, check the settings file. An empty file, one that cannot be read, or one with invalid contents stops startup, whether it is `~/.srt-settings.json` or was supplied through `--settings`. A `--settings` path with no file behind it has the same effect. By contrast, startup proceeds if you omit `--settings` and `~/.srt-settings.json` is absent. These checks are part of the sandbox runtime, `@anthropic-ai/sandbox-runtime`, which is a beta research preview.